# The Projects Endpoints of the Claude Compliance API

The Claude Compliance API groups its project operations under one base path, `/v1/compliance/apps/projects`. The operations work at three levels: the collection of projects, a single project, and a single project document.

At the collection level, `GET /v1/compliance/apps/projects` lists project metadata and supports filtering. Results are sorted chronologically by `created_at`, in ascending time order, so earlier projects come before later ones.

A single project is addressed by its identifier. A GET on that path returns detailed information as a `ProjectRetrieveResponse` object, and a DELETE on the same path deletes the project for compliance purposes. Two sub-paths describe what is connected to the project. The `attachments` path lists the files and documents attached to it, and the `collaborators` path lists the users, groups and organization-wide grants on it.

```
GET    /v1/compliance/apps/projects/{project_id}
DELETE /v1/compliance/apps/projects/{project_id}
GET    /v1/compliance/apps/projects/{project_id}/attachments
GET    /v1/compliance/apps/projects/{project_id}/collaborators
```

Project documents have paths of their own, which contain a document identifier and no project identifier. The plain GET retrieves the document's content and detailed information. Appending `/metadata` returns the document's metadata without the content body. The DELETE removes the document for compliance purposes.

```
GET    /v1/compliance/apps/projects/documents/{document_id}
GET    /v1/compliance/apps/projects/documents/{document_id}/metadata
DELETE /v1/compliance/apps/projects/documents/{document_id}
```

Of these eight operations, six are reads and two are deletions, one for a project and one for a project document.